`BetaToolRunner` in the Anthropic Go SDK automatically handles the conversation loop between Claude and your tools. Each iteration begins by sending the current messages to Claude. The runner then looks at the returned message's `StopReason`, the field that says why Claude stopped. If the value is `tool_use`, the runner executes the requested tools in parallel and adds their results to the conversation, and the loop repeats.